**Completing a fillable PDF while watching it fill**

Someone who wants to complete a PDF form with Claude and see the entries appear on the page can use a plugin command built for that job. It works interactively in a live viewer, giving visual feedback field by field, and it optionally accepts a file path or a URL for the document. The command is `/pdf-viewer:fill-form`, part of the PDF Viewer plugin in anthropics/knowledge-work-plugins, an Anthropic repository on GitHub.